More data can stand behind a sales brief without altering what the brief looks like. That is the aim of a reference file that brings Shopify and Stripe into a small business's sales analysis: Shopify supplies detail about individual products, while Stripe supplies recurring revenue. The owner still receives a brief with the same shape as before. The file is called "More sources," and it belongs to the content-strategy skill of Anthropic's Small Business plugin in the anthropics/knowledge-work-plugins repository on GitHub.